**The Activity Feed and the member's email domain**

The Compliance API Activity Feed stopped recording account-level activities for every member on November 13, 2026. These are activities that belong to a member's account, including sign-outs, account deletions, and sign-ins by email link or social login. From that date, the feed recorded them only if the parent organization had verified the domain of the member's email address. SSO sign-ins were unaffected and continued to be recorded as before.